# Worked example: turning thinking off on different Claude models

A developer runs a ticket-tagging job through the Claude Messages API and wants responses with no thinking. The `thinking` object offers `{"type": "disabled"}` for this, and it takes no other fields. The contrasting type, `"adaptive"`, leaves it to Claude whether and how much to think, and allows `display` and `block_binding`. She considers five models, all of which think adaptively when the field is absent.

**Claude Sonnet 5.** The value is accepted and thinking is off:

```json
{"model": "claude-sonnet-5", "thinking": {"type": "disabled"}}
```

**Claude Haiku 5.5.** Here the result depends on effort, the `output_config.effort` setting for how much work goes into the response. This fragment is valid:

```json
{
  "model": "claude-haiku-5-5",
  "thinking": {"type": "disabled"},
  "output_config": {"effort": "medium"}
}
```

It would also work at `low` or `high`. Raising effort to `xhigh` or `max` produces a 400 error.

**Claude Opus 5.** The rule is the same as for Haiku 5.5: `"disabled"` succeeds up to `high` and fails above it.

**Claude Mythos Preview.** The `"disabled"` type returns a 400 error, so this model doesn't fit her goal.

**Claude Sonnet 5.5.** It rejects `"disabled"` too. It is the only model that accepts `"between_tools"`, which removes up-front thinking at `high` effort or lower while progress updates return with text.

She then asks whether a small token budget could limit thinking instead. That would need `"enabled"` (deprecated extended thinking), which returns a 400 error on Sonnet 5, Haiku 5.5, Opus 5 and Sonnet 5.5. Of the five, only Mythos Preview accepts it.